**The Setup token certificate option**

**Setup token** is the last of three certificate options for a Claude Enterprise MCP tunnel, meant for deployments where neither **Your own server certificate** nor **Your own CA** fits. The stack's setup component creates the certificate authority (CA) and the server certificate for `mcp-proxy`, the stack's proxy. It then adds the CA using the Owner's setup token and the tunnel certificate API, which is in beta. The CA key ends up in the deployment. Let the Owner know that a setup token is needed.